The ICD-10 connector in Claude lets a Clinical Documentation Improvement (CDI) specialist or an auditor test whether a diagnosis is coded at the most specific level by requesting a code hierarchy. A sample prompt reads: "Show me the hierarchy of breast cancer diagnosis codes to identify if we're using the most specific code". Among the connector's tools, `get_hierarchy` retrieves the full code family tree under a category prefix and shows parent-child relationships. The codes come from the 2026 ICD-10-CM set.